Anyone building a Model Context Protocol (MCP) server needs a way to check the access tokens that arrive with requests, because accepting tokens issued for other resources can let an attacker compromise the server. MCP authorization, version 2026-07-28, makes one external reference mandatory for this job. For validating inbound tokens, the server MUST follow the guidelines in Section 5.2 of OAuth 2.1.